Revising an existing presentation in the chat, whether that means rewriting or redesigning slides, adding new ones, putting in images or reorganizing the deck's structure, is covered by one plugin in the Claude marketplace. According to its listing, these changes work on a deck created moments earlier in the conversation and equally on any deck the user had before. That plugin is Beautiful.ai.